**Q: How long did DXC need to get its Claude workers' comp app working, and what did it give the model?**

Eight hours, according to Bill Pieroni, DXC Technology's Global AI, Strategy & Growth Executive. The app was a Smart App, DXC's term for a purpose-built agent that does a single job, and this one addressed pre-injury average weekly earnings, the number that determines what an injured worker receives while recovering. Pieroni listed the inputs this way: "We fed Claude the regulations, the legislation, documented rules, our system algorithms, and our own DXC calculators." He described the result as "We stood a working SmartApp up in eight hours."